# Briefing: the Code with Claude session "Claude and Sol the Trophy Tomato"

**The claim.** "Claude and Sol the Trophy Tomato" is a Code with Claude session about a long-running plant-care project. Its description on claude.com states that "Claude kept a tomato plant alive for 100 days with zero human intervention."

**The system.** Three components are credited in that description:

1. A sensor-to-actuator loop. In general usage, a sensor measures conditions and an actuator acts on the physical world, so a loop of this kind links readings to actions.
2. Self-compacting context, included so that a conversation could go on for months. Context is the material a model works from during a conversation, and compacting it means condensing it.
3. A guardian daemon for fail-safe recovery. A daemon is a program that runs in the background.

**The agenda.** The session lists three subjects. One is the architecture of the system. Another is "the Day-30 crash," an incident named for the point in the 100-day run at which it happened. The last is what the description calls "emergent care behavior."

**How to cite it.** The 100-day duration and the absence of human intervention are claims made in the session's own description and should be attributed to it. The phrase "emergent care behavior" is likewise the description's wording.